**I'd like to backfill our dashboard with artifact numbers from late 2025. Can I give Get Artifact Activity an old date, or leave the date off to get everything?**

Neither will work. On the Claude API endpoint `GET /v1/organizations/analytics/artifacts`, the `date` query parameter is required, and it picks the single day that the response covers. The value is a UTC date written as YYYY-MM-DD, such as `date=2026-09-01`. The earliest date it accepts is 2026-01-01, so 2025 is out of range and your backfill can start no earlier than January 1, 2026. To cover a longer period, send one request per UTC day, using an API key with the `read:analytics` scope.